**Q: I know the search box in Sentry's web UI well. Does the same syntax work for issue search in the API?**

Yes. According to the `sentry-api` skill reference in Anthropic's claude-tag-plugins repository, the issue search grammar in the API is the same as in the UI. It goes in the `query` parameter, and the reference lists these forms, with `|` separating alternatives:

```
is:unresolved|resolved|ignored|assigned|unassigned|for_review
level:error|warning|info
assigned:me|user@x|team:slug
release:<version>|latest
environment:<env>
firstSeen:>2024-01-01
lastSeen:-24h
age:-24h
timesSeen:>100
has:<tag>
!has:<tag>
```

Beyond these, any arbitrary `tagKey:tagValue` pair can be used as a filter, and free text performs a message search.